**Decision guide: controlling plugins and prompts from a host app**

A host that embeds the Claude Agent SDK for TypeScript can restrict plugin marketplaces, detect plugins that failed to load, and decide how prompt text is interpreted.

| Need | Use | Added in | Condition |
|---|---|---|---|
| Allow only listed marketplaces | `strictKnownMarketplaces` in host-supplied `managedSettings` | 0.3.282 | Applies only where admin policy sets no allowlist |
| Block particular marketplaces | `blockedMarketplaces` in host-supplied `managedSettings` | 0.3.282 | Adds to the admin's blocklist |
| Find out which plugin folder failed | `plugin_errors` on `system/init` (`SDKSystemMessage`) | 0.3.283 | Includes `path` for a `--plugin-dir` entry that did not load |
| Send prompt text exactly as written | `verbatimPrompts` option | 0.3.280 | Claude Code 2.1.248+ |

**Allowlist or blocklist?** The two settings combine with admin policy differently. If an administrator has already set an allowlist, the host's `strictKnownMarketplaces` does not apply. A host's `blockedMarketplaces` entries are added to whatever the admin blocks, so they suit a host that needs a marketplace excluded whether or not an admin allowlist exists.

**Verbatim or interpreted prompts?** Choose `verbatimPrompts` when users' text should never trigger Claude Code features. The option turns off `@path` expansion and slash-command dispatch, and on current CLIs no ambient attachments accompany the prompt. Leave it off when users rely on typing file references or slash commands.

**Checking the result.** After starting a session with `--plugin-dir` entries, read `plugin_errors` from the init message and show any listed `path` to whoever configured the plugins.